Oleg's editor extension readies Claude whenever someone opens the chat panel, but many people close the panel without typing anything. He wants those idle processes cleaned up. The extension uses Claude's TypeScript Agent SDK and holds a `WarmQuery`, the handle that `startup()` returns for an already spawned and initialized subprocess.

`WarmQuery.close()` closes the subprocess without sending a prompt, which discards a warm query that is no longer needed. Oleg calls it when the panel closes unused.

`WarmQuery` also implements `AsyncDisposable`, so code with a clear scope can rely on `await using` for automatic cleanup:

```typescript
async function maybeAsk(handle: WarmQuery, text?: string) {
  await using warm = handle;
  if (!text) return; // cleaned up automatically
  for await (const message of warm.query(text)) {
    console.log(message);
  }
}
```